**Briefing for Regulatory Staff: Oversight Content in the NIH/FDA Template**

*Subject:* `FDA-Clinical-Protocol-Template.md`, bundled with the clinical-trial-protocol skill in Anthropic's anthropics/healthcare repository.

**The opening commitment.** The Statement of Compliance has to declare that the trial will follow the protocol, International Conference on Harmonisation Good Clinical Practice (ICH GCP), and the state, local and federal regulatory requirements that apply. Two example statements are supplied, and the author chooses one of them.

**Duties of institutions.** A current Federal-Wide Assurance (FWA) from the Office for Human Research Protections (OHRP) is required of every engaged institution. Each one must also submit the protocol, informed consent documents and recruitment materials for review and approval by an appropriate Institutional Review Board (IRB) or Ethics Committee (EC) that is registered with OHRP.

**Revised consent forms.** Whichever example statement is chosen, the IRB approves all changes to the consent form. A determination is also made about participants who gave consent using a previously approved form, namely whether new consent needs to be obtained from them.

**Where oversight detail belongs.** Section 10.1, Regulatory, Ethical, and Study Oversight Considerations, is divided into 12 subsections. The first four are informed consent process, study discontinuation and closure, confidentiality and privacy, and future use of stored specimens and data. Next come key roles and study governance, safety oversight, clinical monitoring, and quality assurance and quality control. The last four are data handling and record keeping, protocol deviations, publication and data sharing policy, and conflict of interest policy. After 10.1, the template places Additional Considerations at 10.2, Abbreviations at 10.3 and Protocol Amendment History at 10.4.